The Yardi Deal Manager plugin for Claude provides three reporting tools among the 14 tools in its marketplace listing. All three share the prefix `dm_reports_get_`, and their names refer to an activity report, a leasing activity report and a leasing expiry report:

```
dm_reports_get_activity_report
dm_reports_get_leasing_activity_report
dm_reports_get_leasing_expiry_report
```